A new hire at an insurance software firm picks a model in Claude Code and gets a message saying it is "restricted by your organization's settings". She wonders whether choosing the same model another way, such as a command-line flag, would avoid it.

The restriction covers those routes too. Claude Code 2.1.187 added org-configured model restrictions, limits set by the organization, to four places where a model can be chosen: the model picker, the `--model` flag, the `/model` command and the `ANTHROPIC_MODEL` environment variable.

The message appears when a restricted model is selected. It tells her that the limit comes from her organization's configuration, and switching from the picker to `--model`, `/model` or `ANTHROPIC_MODEL` meets the same restrictions.